**Plugin sessions under Chat and Cowork unified**

When members have Chat and Cowork unified turned on (Cowork's features inside claude.ai chat), their plugin use gets its own distinct-session count, measured in the same way as the count in `cowork_metrics`. A parser has to handle two gaps. The whole object is left out of the response where Chat and Cowork unified is not available, and the count can be null on aggregated rows or over a date range when it cannot be computed. The Claude API's Get Plugin Usage endpoint (`/v1/organizations/analytics/plugins`) reports it as `chat_cowork_unified_metrics.distinct_session_plugin_used_count`.